A manufacturer runs on Microsoft's cloud. Its identity architect asks whether Claude in Office has to connect with a key or whether each employee can sign in as themselves.

The Claude Office add-in's direct cloud setup, run through `/claude-for-msft-365-install:setup`, offers two Azure AI Foundry paths. The `foundry` path calls Foundry directly, needs a Foundry resource plus an API key, and uses these manifest keys:

```
azure_resource_name
azure_api_key
```

The keyless `foundry` path uses per-user Entra sign-in. It needs a Foundry resource and the organization's own Entra app, and its manifest keys are:

```
azure_resource_name
entra_sso=1
graph_client_id
entra_scope=https://cognitiveservices.azure.com/.default
gateway_auth_source=entra
```

For individual sign-in, the architect chooses the keyless path and supplies the company's Entra app through `graph_client_id`.